**I found a result in my Claude Managed Agents session for a custom tool call that my app never answered. Should I still run the tool and send mine?**

Skip it. A result that your client didn't send is one of the two signs that a custom tool call (a call your own application would execute) has closed. The other sign is that the call's thread has ended. Look for both at two moments: after an approval, because an interrupt can close a call while someone is approving it, and after reconnecting to a paused session, when you work through the calls left to answer. A call that shows either sign should not be run.